**`/code-review` and `/loop` in a stack of Claude Code skills**

`/code-review` and `/loop` are bundled Claude Code skills that end expansion when stacked after other skills in one message at the terminal prompt. `/code-review` does so because it runs as a forked subagent, and `/loop` because its arguments may start with another command. Any skill of either kind has the same effect. Instead of loading, that token and all the text after it are passed as arguments to the skills already expanded.

```text
/write-tests /code-review
```

Here `write-tests` loads, and `/code-review` becomes its argument text.